**Stopping a dangerous Bash command in the Python Agent SDK**

An agent can be kept from running a command such as `rm -rf /` by inspecting the Bash call in a hook. Inside the callback, the command text comes from `input_data["tool_input"].get("command", "")`. When that string contains the dangerous pattern, the callback returns this dictionary:

```python
return {
    "hookSpecificOutput": {
        "hookEventName": "PreToolUse",
        "permissionDecision": "deny",
        "permissionDecisionReason": "Dangerous command blocked",
    }
}
```

The reason string states why the call was refused. In the Python Agent SDK, the event to register this callback under is `PreToolUse`, and the field that does the blocking is `permissionDecision` with the value `"deny"`.